**Q: Are there workspaces where `user_profile_id` can't be set? I was going to put one on all of ours, the default one included.**

Two cases are ruled out in the Claude API's Update Workspace endpoint (`POST /v1/organizations/workspaces/{workspace_id}`, beta organization API). First, the default Workspace can't have a user profile, so leave it out of the plan. Second, `user_profile_id` can't be set on a Workspace whose External Key, the customer-managed encryption key attached through `external_key_id`, isn't bound to that user profile.

For the remaining Workspaces, consider the effects before attaching. Every inference request through the Workspace must then name that user profile, and the API rejects requests naming none or another. The setting can't be replaced or removed afterward.